# Design Note: Join Keys for Claude Compliance API Data

A store that combines directory data with Activity Feed, chat, project, and session records from the Claude Compliance API needs stable keys for organizations and for users.

**Organization key.** Use the `uuid` from the List organizations endpoint (`/v1/compliance/organizations`). The same string appears as `{org_uuid}` in per-organization paths and as `organization_uuid` on Activity Feed, chat, project, and session records. No conversion is needed for the join.

**The field named `organization_id`.** Its format depends on where it appears. Activity Feed, chat, and project records carry the `org_`-prefixed form, which most other Anthropic APIs use too. On chat and project records the field is deprecated, and `organization_uuid` replaces it. The effective-settings endpoint, which reports the data-privacy, security, and capability settings in force for one organization, is different: its `organization_id` is the bare UUID and matches `uuid`.

**User key.** Use the `user_...` ID returned by List organization users.

**Where the keys work as filters.**

| Query | Organization filter | User filter |
| --- | --- | --- |
| Activity Feed | `organization_ids[]` | `actor_ids[]` |
| Chats and messages | `organization_ids[]` | `user_ids[]` |
| Remote session list | `organization_ids[]` | `user_ids[]` |
| Local session list | None | None |

The `organization_ids[]` filter takes either the `uuid` or the `org_`-prefixed form, so stored UUIDs can be sent as they are. Local sessions cannot be narrowed by organization or user in the request. To attribute one to a person, read `user.id` on the session object and match it against the stored user key.